**Q: A colleague is moving to a new laptop and wants to take their Claude Desktop data along. Can they export it, and what ends up in the file?**

In Claude Desktop on 3P (third-party deployments), set `claudeAiImport.exportEnabled` (boolean, default false) to let users export their Claude data on the device as a zip file for import on another device. It has no effect unless import is also enabled:

```json
{
  "claudeAiImport": { "enabled": true, "exportEnabled": true }
}
```

The zip can hold sessions, projects and their files, memory, scheduled tasks, saved skills, uploaded plugins, artifacts other than live artifacts, some app preferences, and local MCP server commands. Passwords or API keys inside those items are included, so treat the file as sensitive data. This setting does not cover the `/export` command.